`currency`, `created_at` and `updated_at` are three descriptive fields of the `SpendLimit` object, which represents a configured spend cap in the Claude platform's organization API. `currency` is the ISO 4217 code of the organization's billing currency, and it supplies the unit in which the limit's `amount` is expressed. `created_at` is an RFC 3339 datetime marking when the spend limit was created, and `updated_at` is an RFC 3339 datetime marking when it was last modified.